**Q: Our admins would like to handle requests for higher spend limits from an internal tool. What does the Claude API offer for reviewing and deciding on them?**

The Claude API beta reference has four endpoints for spend limit increase requests:

```
GET  /v1/organizations/spend_limit_increase_requests
GET  /v1/organizations/spend_limit_increase_requests/{spend_limit_increase_request_id}
POST /v1/organizations/spend_limit_increase_requests/{spend_limit_increase_request_id}/approve
POST /v1/organizations/spend_limit_increase_requests/{spend_limit_increase_request_id}/deny
```

The first lists the requests, with the most recent first. The second retrieves a single request by its ID. Decisions are made with a POST: `/approve` approves a request and `/deny` denies it. Both of those actions are described as applying to a pending request, so your tool would list the requests, look at one, and then approve or deny it while it is pending.